**Q: I chose Pause project at the exact moment Claude was writing from the project's chat to one of my threads. Is that message lost without Claude knowing?**

Claude finds out. If Claude in a Cowork project's chat was writing to a thread just as you paused the project, it learns after you choose **Resume** that its message didn't arrive, and it can send the message again. **Pause project** is under **Advanced** in the project's settings, and it stops Claude's work in the project. It's available if your organization deploys Claude Desktop with its own model provider and has turned on the project coordinator.